**Questions and answers: AI analysis inside email-agent actions**

These answers concern the action-creator skill in the email-agent demo of Anthropic's claude-agent-sdk-demos repository. The skill guides Claude in writing actions, which are email operations that a user triggers with a click in chat.

*How does an action handler get AI help?* It calls `context.callAgent()`, which the skill's best practices name as the tool for intelligent processing. The `context` argument is the handler's runtime context.

*What does the AI-powered email processing pattern do?* The handler gets an email, has the AI analyze it, uses the result to take an action, and returns a summary. The skill's example analyzes a bug report and then emails engineering with `context.sendEmail`:

```typescript
const email = await context.emailAPI.getEmailById(emailId);
const analysis = await context.callAgent({
  prompt: `Analyze this bug report: ${email.body}...`,
  maxTokens: 1000
});
```

*How is forwarding with enhancement built?* After fetching and analyzing the email, the handler composes a forward with the priority at the front of the subject and the analysis placed above the original text. It sends the forward and labels the original:

```typescript
await context.sendEmail({
  to: "team@company.com",
  subject: `[${priority}] ${email.subject}`,
  body: `AI Analysis:\n${analysis}\n\nOriginal:\n${email.body}`
});
await context.addLabel(emailId, "FORWARDED");
```

*What about failures?* The skill tells Claude to always wrap operations in try-catch and to return meaningful errors. Whether the action succeeds or fails, the message it returns should be human-readable.

*Where do debugging details go?* They go to `context.log()`, which the skill recommends both for debugging and for keeping an audit trail.